A research associate has been asked to hand the head of equities a preview of one company's upcoming results, short enough to print, and she wants to know what the finished document should look like. The earnings-preview-beta skill, part of S&P Global's partner-built plugin in the anthropics/financial-services repository, answers this in its report template. The template defines a single-company earnings preview as one HTML report with charts drawn by Chart.js, a JavaScript charting library loaded from a CDN.

Three style rules shape her output. The report targets 4-5 printed pages in total, and the appendix is additional to that count. Arial Narrow is the font for body text, headings, tables and charts. Emojis are banned everywhere, including headings, tables, chart labels and body text, because, in the template's words, "This is a professional research document."